**Q: In the Python Claude Agent SDK, I send a second question through `ClaudeSDKClient`. Do I have to pass `resume` with an ID so it remembers the first one?**

You don't. `ClaudeSDKClient` manages session IDs internally, where a session is the agent's accumulated conversation history. Every `client.query()` call on the same client instance continues that one session, so later queries have the full context of earlier ones without `resume` or an ID.

To read the output, iterate over `client.receive_response()`, which yields the messages for the current query:

```python
await client.query("Now refactor it to use JWT")
async for message in client.receive_response():
    print(message)
```

The condition to respect is reusing the same `client` object for both questions.